When Ben resizes the window of his Linux video app for a fitness coaching service, faces stretch sideways and the picture hugs one corner. He wants it to keep its proportions and stay in the middle.

`QtVideoWidget::paintEvent` in the Zoom plugin's SDK wrappers guide (`anthropics/knowledge-work-plugins`) does both for Zoom video shown in Qt:

```cpp
void QtVideoWidget::paintEvent(QPaintEvent* event) {
    QPainter painter(this);
    QMutexLocker lock(&m_mutex);

    if (!m_currentFrame.isNull()) {
        // Scale to fit with aspect ratio
        QImage scaled = m_currentFrame.scaled(
            size(), Qt::KeepAspectRatio, Qt::SmoothTransformation);

        // Center the image
        int x = (width() - scaled.width()) / 2;
        int y = (height() - scaled.height()) / 2;
        painter.drawImage(x, y, scaled);
    }
}
```

The method locks the mutex that guards the stored frame and draws only when that frame is non-null. `Qt::KeepAspectRatio` fits the frame to the widget's size without distorting it. Halving the leftover width and height gives the centered position, where `QPainter::drawImage` paints the scaled image.